**Status of Anthropic SDK OpenTelemetry tracing, platform by platform**

OpenTelemetry support in the Anthropic SDK, which emits spans for SDK requests and tool runner tool uses, has stable status on seven platforms:

- Claude API
- Amazon Bedrock
- Amazon Bedrock (bedrock-runtime)
- Claude Platform on AWS
- Claude Models on Google Cloud (Anthropic managed)
- Claude Models on Google Cloud (Google managed)
- Microsoft Foundry

The two Google Cloud offerings count separately, as do the two Amazon Bedrock entries, and each one is stable.